**I want zero reasoning from Claude Haiku 5.5 for a tagging job. Possible?**

Yes, with a condition on effort. Claude Haiku 5.5 thinks adaptively when the Messages API request has no `thinking` field, so you must switch it off explicitly:

```json
{"thinking": {"type": "disabled"}, "output_config": {"effort": "low"}}
```

`"disabled"` means no thinking, and nothing else goes in that object. Claude Haiku 5.5 honors it when `output_config.effort` is `low`, `medium`, or `high`, and returns a 400 error at `xhigh` or `max`. Claude Opus 5 follows the identical rule. Claude Sonnet 5, also adaptive by default, lets you disable thinking without that effort ceiling. Don't reach for a small token budget as an alternative: all three models reject `"enabled"` (extended thinking) with a 400 error.